The `watchlist` skill belongs to the partner-built Common Room plugin in the anthropics/knowledge-work-plugins repository on GitHub. It monitors a seller's accounts and champions for what changed since the last check. The changes it covers are intent and web visits, score jumps, new people engaging, hiring and news, opportunity changes, buyers who left, and champions who joined a new company. After gathering these, the skill ranks what needs action and hands off the follow-up. Its file is `partner-built/common-room/skills/watchlist/SKILL.md`, and its frontmatter names it this way:

```
name: watchlist
```